**I named my Claude Managed Agents environment "my-dev-env" in Java. Is that name also its ID?**

No. The name is the label you set with `.name("my-dev-env")` on `EnvironmentCreateParams.builder()`, while the identifier comes back on the object that `client.beta().environments().create(...)` returns. If you assigned that result to a variable called `environment`, read the identifier with `id()`:

```java
System.out.println("Environment ID: " + environment.id()); // env_...
```

The value has the form `env_...`, so the prefix tells you that you are looking at an environment ID. The call is part of the beta namespace of the Anthropic Java SDK (`com.anthropic:anthropic-java`).